An alert rule that compares scan results with the string `credential-exposure` may go quiet after a routine dependency update, even though nobody edited the rule. In the Claude Enterprise Plugins API, the hyphenated spelling of `content_scan.reason` is returned only to requests that carry a particular beta header, which some SDK and `ant` CLI releases send on the caller's behalf. Once the upgraded release stops sending it, the value arrives as `credential_exposure`. The header responsible is `anthropic-beta: ce-plugins-2026-09-01`.